**Once I've set up the employment plugin in Claude for Legal, is its configuration fixed? And where does it live?**

It isn't fixed. The Employment Counsel Plugin (`employment-legal`) in Anthropic's claude-for-legal repository keeps its configuration in a file called the practice profile, stored here:

```
~/.claude/plugins/config/claude-for-legal/employment-legal/CLAUDE.md
```

According to the plugin's README, this profile "isn't static" and improves as you use the plugin. Setup begins with the cold-start interview, `/employment-legal:cold-start-interview`, which asks which states and countries you have employees in, reads your handbook and three recent termination memos, and builds a jurisdiction-aware escalation table. The stored configuration survives plugin updates.